**Attach Bundle (Claude Tag API, beta)**

Attach Bundle connects a Claude Tag Bundle to a Slack channel or a Slack workspace. A Bundle holds grants such as Plugins, repositories, credentials and domains. When the Bundle is attached to a workspace, it can be used in the workspace and in every channel in it.

```http
POST /v1/organizations/claude_tag/bundles/{bundle_id}/targets
```